**Causes of `NOT WIRED`**

`NOT WIRED`, printed by the self-test of the Python probe `drop_block_probe.py`, means that an edited history produced no dropped thinking block, so the preserved-thinking check used by models such as Claude Fable 5.2 was not running. The causes to check include:

- The model id is wrong.
- The platform lacks the binding controls.
- The beta header (`thinking-binding-controls-2026-08-01`) is missing.
- The field is misspelled.
- A gateway or proxy between the harness and the Claude API drops the `anthropic-beta` header or the `block_binding` field.